**Last night's scheduled Claude Managed Agents job never produced a session, yet the schedule is still active. I thought any failure stopped it?**

Only some failures do. A scheduled run that doesn't create its session fires `deployment_run.failed`. Fetch the deployment run named by `data.deployment_run_id` and read `error.type` and `error.message` to see the cause.

The deployment pauses itself, firing `deployment.paused`, only when the error is non-recoverable: an archived subagent, or an archived or missing environment. Recoverable failures, rate limits among them, don't auto-pause it, which fits what you saw. If you want to hear about every failed scheduled run, subscribe to `deployment_run.failed`, because `deployment.paused` misses the recoverable ones.